**Pre-merge checklist for Java code that inspects or tidies a Managed Agents session**

Use these checks on code written with the Anthropic Java SDK against Claude Managed Agents (beta). *Resources* are the items attached to a session. *Session files* are the entries that a file listing returns when it is scoped to that session.

**Resources**

- [ ] Entries from `client.beta().sessions().resources().list(session.id()).data()` are narrowed before use. They form a discriminated union, since files and GitHub repositories can both be attached. Look for `isFile()` paired with `asFile()`, or `isGitHubRepository()` paired with `asGitHubRepository()`, ahead of any read of `id()` or `_type()`.
- [ ] A detach call leads with the resource's `sesrsc_` ID, and the session ID is given through the params:

```java
client.beta().sessions().resources().delete(resource.id(),
    ResourceDeleteParams.builder().sessionId(session.id()).build());
```

**Session files**

- [ ] The listing sets both the scope and the beta value, and the loop runs over `page.autoPager()`:

```java
var page = client.beta().files().list(FileListParams.builder()
    .scopeId(session.id())
    .addBeta("managed-agents-2026-04-01")
    .build());
```

- [ ] A listing taken at the instant the session goes idle is not assumed to be complete. Output files may need a few seconds to be listed.
- [ ] The loop contains `if (!entry.downloadable().orElse(false)) continue;`. Mounted files appear among the outputs, which is why the test exists. The value may be absent, and absence counts as not downloadable.
- [ ] Downloads are saved by ID in a per-session directory:

```java
var outDir = Files.createDirectories(Path.of("session_files", session.id()));
var target = outDir.resolve(entry.id());
```

- [ ] `entry.filename()` is confined to display, for instance a log line that prints it after `entry.id()`. The name came from the agent or the uploader, so it should not determine where a file is written.